A seller built a personal flow in Gong and wants to be sure it appears when Claude lists where her contacts could go. The Common Room plugin's contact-actions skill uses the tool `commonroom_list_action_destinations`, called for a given action, and its `kind` value decides what comes back. `kind: provider` lists connected providers; for a CRM export, the provider ID is itself the destination. `kind: destination` lists that provider's sequences, campaigns or call lists. `kind: sender` lists who can send. Her case depends on one more rule. For Gong, HubSpot, Outreach and Zoom Engage, the skill says to pass the sender when listing destinations, so that personal flows and sequences show up. With her as the sender, her Gong flow is included in the list.